**A product that resembles three examples at once**

A language school's app, built on Claude, recaps recorded tutoring sessions, answers billing questions, and suggests courses from the school's list. The developer searches Claude Platform's example offerings for a matching row and finds three partial fits.

No row has to match. Claude Platform sorts offerings into promptable and non-promptable by what end customers, the people using the product, can do. Each listed example is only a typical version of its product, classified with the test in "Promptable and non-promptable offerings." A real product might work differently, so the developer applies that same test to the app as built. Useful things to check include whether students can add to or change the recap instructions, whether the billing helper declines everything outside the school's help content, and whether course suggestions arrive with Claude's unrestricted replies beside them.